**Enabling a beta feature in the TypeScript Agent SDK**

Beta features are switched on through an option called `betas`. In `@anthropic-ai/claude-agent-sdk`, exactly one beta identifier is typed as available for that option:

```typescript
"context-1m-2025-08-07"
```

The identifier begins with `context-1m` and ends with the date `2025-08-07`. No second string is part of the type that describes these features, which the TypeScript Agent SDK calls `SdkBeta`.